**Lecture notes: why reading less can produce better answers**

A model's context window holds everything that it must read before it responds. Tool results are a large source of that material, and much of a typical result has no bearing on the question. Programmatic tool calling on Claude Platform addresses this by changing who receives the result. Claude writes a program that runs in a code execution container (tool version `code_execution_20260120` or later), and the program calls the developer's tools. Each result is delivered to the running program and is not loaded into the context window. The program can discard rows, compute totals or otherwise reduce the data, and Claude sees only the final output. Large data processing is therefore one of the main uses of the feature.

An expense audit makes the scale concrete. Suppose the question is which of 20 employees have overspent their budgets. Handled the traditional way, the job costs 20 separate model round trips and drags thousands of expense line items into context. One script can instead perform the 20 lookups, compare spending with limits, and report only the people who went over. The material that Claude reasons about drops from hundreds of kilobytes to a few lines.

Measured results point in the same direction. BrowseComp and DeepSearchQA are agentic search benchmarks: they test multistep web research and complex information retrieval. On benchmarks such as these, layering programmatic tool calling over basic search tools raised performance by 11 percent on average, and input token use fell by 24 percent. Both figures describe agentic search with basic search tools as the baseline, which is the condition to state when quoting them.